A plant whose CAD system is SolidWorks, Creo, NX or Inventor cannot currently have its models reached through a connector, since none of the four is covered. Such a plant is left with the paths that work without CAD. Nothing stands behind Fusion as a second option, which is what the Claude for Manufacturing plugin means when its `cad-adapter.md` says: "There is no fallback CAD backend."